**Q: I set `"file": "^package\\.json"` in my Claude Code plugin's `manifestDeps` signal and it never matches. I've written plenty of regexes, so what am I missing?**

The anchor is on the wrong end. In `manifestDeps`, the `marketplace.json` relevance signal that checks package manifests Claude has read, `file` is a regular expression tested against the manifest's path. That path is typically absolute, so it begins with directories instead of the file name. Anchor the pattern at the end with `$`.

Separators are the second trap. Claude Code doesn't normalize them for this signal, unlike `cwd` and `filesRead`, so Windows paths arrive with backslashes. Accept both separators with a character class:

```json
"file": "[/\\\\]package\\.json$"
```

This version matches `package.json` after either a forward slash or a backslash.